An accountant handles the books for two clients. One is a marketing agency on a Claude Team plan, and the other is a manufacturer on a seat-based Enterprise plan. Both pay for staff to keep using Claude past their seat limits, and she needs to know when each charge lands.

The feature is usage credits in both cases, but the timing is opposite. On the Team plan, an Owner buys credits in advance and keeps consumption in check with spend limits, so the agency pays before the work is done. On the seat-based Enterprise plan, usage credits are invoiced at the end of each month, and the amount reflects what members actually used during that billing period. She books the agency's charge as a prepayment and the manufacturer's as a month-end bill.